An analyst who wants one consolidated report on the risk and return of a bond portfolio needs four pieces of work done: prices for all holdings, reference data to describe them, projected cashflows, and stress tests under rate scenarios. The LSEG Financial Analytics Plugin bundles these into a single command named `/review-fi-portfolio`. The plugin is partner-built, and it is published in the anthropics/financial-services repository on GitHub, which belongs to Anthropic.